**Told to match thinking settings in the pre-warm, but matching them throws an error**

*We're on Claude Mythos Preview with `thinking.type: "enabled"`. I added it to my `max_tokens: 0` call and got `invalid_request_error`. Did I format it wrong?*

Your formatting isn't the cause. The Claude API rejects `max_tokens: 0` together with `thinking.type: "enabled"`, so a prompt cache pre-warm cannot match extended-thinking traffic. That affects every model accepting the setting: Claude 4.6 and earlier, and Claude Mythos Preview. The advice to copy `thinking` and `effort` can be followed for adaptive-thinking traffic, and yours is the exception.

You can still send the pre-warm without that setting. Whether it helps depends on where the model renders its thinking configuration in the prompt, which isn't documented per model. Look at `cache_read_input_tokens` on the first real request to find out.